After a grader reports `satisfied` and the agent's work is finished, does the record of that work go away? In Claude Managed Agents (beta), the transcript stays in place until the developer deletes it. Deletion by the developer is what ends its persistence. The behavior goes with what a session is: a stateful resource. It holds for Managed Agents sessions generally, including those driven by an outcome, which is a defined end result that the agent iterates toward.